**I heard that rebuilding a full Office agents session from OpenTelemetry data only works if people sign in with Claude.ai. True?**

That's mistaken. Reconstructing a session from the spans in your custom OpenTelemetry collector produces a complete, ordered transcript of the interaction in both modes: Claude.ai deployments and direct provider deployments (Amazon Bedrock, Google Vertex AI, or a gateway).

The difference lies in identifying the user. Claude.ai deployments let you filter by `user.email` or `user.account_uuid` along with `session.id`. Direct provider spans lack those user attributes, so you filter by `session.id` and correlate against identity provider logs. From there, both modes order `agent.query` spans by timestamp. One limit applies to both: assistant response text is not included in the emitted span data.